Marta, a platform engineer, is building one shared helper that all her team's Claude Code automation scripts will call to print their responses. She needs to know which fields she can include no matter which event triggered the script.

These scripts are Claude Code hooks, and their JSON output has five universal fields. `continue` (default `true`) ends Claude's turn when set to `false`. `stopReason` is the message shown to the user in that case. `suppressOutput` has no effect. `systemMessage` is a warning shown to the user. `terminalSequence` is an escape sequence that Claude Code emits on the hook's behalf.

Every event accepts all five, but acceptance doesn't guarantee an effect. Some events discard them or deliver `systemMessage` somewhere other than the transcript. `Notification` and `StopFailure`, for example, discard `systemMessage` and `continue`, though `terminalSequence` still works there in an interactive session, from a hook that isn't running in the background.